**Q: I look after our organization's setup in Runway rather than the releases. I assumed the Runway (runway.team) connector for Claude only had release and build tools. True?**

That assumption is wrong. Managing your team and organization in Runway is a stated use of the Runway (runway.team) connector for Claude, and so is asking agents for information about your org and apps. Its organization, app and group tools include:

```
get_org
get_org_metrics
get_app
create_user_group
delete_group
```

The three `get` tools name the org, org metrics and an app. The two group tools are not named symmetrically: the creation tool is `create_user_group`, while the deletion tool is `delete_group`, without the word "user".